# Walkthrough: connecting GitHub to Claude Code cloud sessions from the terminal

Marco uses the GitHub CLI (`gh`) on a Pro plan and wants his Claude Code cloud sessions to use its token for GitHub access. The command for that is `/web-setup`.

His first attempt is at the shell prompt, which is the wrong place, because `/web-setup` is a Claude Code CLI command. He launches `claude` and types it there:

```text
/web-setup
```

Claude Code replies "Not signed in to Claude. Run /login first." Marco had signed in months ago, but an expired sign-in produces the same message as a missing one. He runs `/login`, signs in with his claude.ai account, and enters `/web-setup` again.

This time it warns that his token doesn't have the `workflow` scope. He could proceed, but he intends to have Claude edit GitHub Actions workflow files, and GitHub can reject such pushes from a token without that scope. In his shell he runs the following, then repeats `/web-setup` in Claude Code:

```bash
gh auth refresh -s workflow
```

A week later a repository he needs doesn't appear. Sessions connected through `/web-setup` reach whatever repositories the `gh` token can access, so he tests whether his GitHub CLI login can see it:

```bash
gh repo view OWNER/REPO
```

His current login sees the repository. Marco recalls switching `gh` accounts after he connected, and the remedy for that is to run `/web-setup` again.